`AgentToolContext` no longer accepts `unrestricted_paths`; passing that old option raises an error. In the SDK for self-hosted Claude Managed Agents sandboxes, this context confines the file tools (`read`, `write`, `edit`, `glob`, `grep`) to the working directory plus a list of permitted directories. To widen that reach, put each additional directory into `allowed_roots` (`allowedRoots` / `AllowedRoots`) and remove `unrestricted_paths` from your code.